A single `cache_control` field at the top level of a Claude request is enough to turn on prompt caching, which reuses a cached prompt prefix to reduce processing time and cost. With that one field, the breakpoint lands on the last cacheable block and shifts forward as new turns extend the conversation. Claude Platform calls this mode automatic caching.